**Stopping researchers from sending feedback to Anthropic**

When Claude's safeguards pause a chat in Claude Science and a member chooses to send safety feedback, Anthropic receives a copy of the conversation with it, for use in future improvements to its safety systems. A Team or Enterprise organization can prevent its researchers from giving feedback. The change is made by an Owner, who opens **Organization settings**, goes to **Data and privacy**, and switches off **Rate chats**.